Portable paths are the goal when a Claude Code plugin's Model Context Protocol (MCP) configuration points at files, and hardcoded absolute paths are listed as something not to do. The mcp-integration skill in the plugin-dev plugin meets this goal by having every file reference use `${CLAUDE_PLUGIN_ROOT}`. An inline server in plugin.json shows the form:

```json
{
  "name": "my-plugin",
  "version": "1.0.0",
  "mcpServers": {
    "plugin-api": {
      "command": "${CLAUDE_PLUGIN_ROOT}/servers/api-server",
      "args": ["--port", "8080"]
    }
  }
}
```